An `agent_toolset_20260401` entry in an agent's `tools` array can enable the Claude Managed Agents toolset and still exclude the web tools. `default_config` turns the tools on and sets the permission policy, while `configs` switches off `web_fetch` and `web_search` by name. In TypeScript:

```typescript
{
  type: "agent_toolset_20260401",
  default_config: { enabled: true, permission_policy: { type: "auto" } },
  configs: [
    { name: "web_fetch", enabled: false },
    { name: "web_search", enabled: false },
  ],
}
```

With `auto`, a call can pause for approval. Answer `deny` if nobody is watching the run, and never answer `allow` to every paused call.